**Troubleshooting: the Claude Messages API returns 503 `cmek_key_unreachable`**

*Symptom.* Calls to the Messages API in a Claude Platform workspace fail with a 503 error whose code is `cmek_key_unreachable`. Nobody in your organization got an email about it.

*Applies to.* Workspaces with a customer-managed key (CMEK), meaning a key you keep in AWS KMS, Google Cloud KMS or Azure Key Vault and that Anthropic uses to encrypt your data. CMEK is available through Enterprise Frontier Safeguards (in beta) and through other access routes.

*Cause.* The key management service that holds your key can't be reached. The missing email is expected, because no one is told about this event. The trouble may be older than your first error, since requests can keep working for up to an hour before the workspace begins rejecting them.

*Fix.* Restore access to your key management service. The Messages API requests that received the 503 are ones you can retry.

*If you also run batches.* The Message Batches API does its own retrying in this situation. It continues until your key is available again or the batch expires, whichever happens first.

*What was lost.* Data that was stored before the outage is unchanged. Records that Anthropic couldn't encrypt while the service was unreachable aren't kept, so don't expect them to appear once access returns.